Kofi, a platform engineer, has started faking JSON files so that he can prototype an alert-triage agent. An hour in, he has a few invented alerts and nothing that ties them to deploys or earlier outages.

He can drop that work and use the SRE / Incident Response Agent breakout of Anthropic's agent-sdk-workshop repository, which runs on five kinds of mock data:

- Service status gives health state, dependencies and recent deploys.
- Alerts list what has fired recently.
- Metrics are plausible time series generated by `query_metrics`.
- Runbooks include RB-001, which matches the breakout's checkout incident.
- Past post-mortems let the agent check whether a problem has happened before.

These pieces support one scenario, a checkout service alerting on error rate after a deploy. Kofi gets them by running `./workshop breakout sre-agent` from the repository root.